**Q: I'm new to this and the idea of "async tools" is a bit abstract. Could you walk me through what actually happens in a real task?**

Anthropic illustrates it with a request that has two unrelated parts: run a 20-minute test suite and write release notes. On a model that supports async tools (Claude Opus 4.8 and newer at the December 9, 2026 launch), the sequence goes like this. Your application tells Claude that the tests are still running, so Claude turns to the release notes and writes them during the run. When the test suite finishes, your application sends Claude the results, and Claude can then look into any failures. Without async tools, Claude would wait for the test results before continuing.